Priya is writing the stop button for a desktop research assistant that talks to Model Context Protocol (MCP) servers. Her first draft sends a made-up message with a field called `id` and a mandatory explanation, and she suspects the shape is wrong.

MCP specification version 2026-07-28 defines the right shape. The message is a `notifications/cancelled` notification, and its params object is `CancelledNotificationParams`, which has three fields. `requestId`, of type `RequestId`, is the only one she must include. `reason`, a string, is optional, so the explanation does not have to be mandatory in her code. `_meta`, of type `NotificationMetaObject`, is optional too.

```json
{
  "jsonrpc": "2.0",
  "method": "notifications/cancelled",
  "params": {
    "requestId": "123",
    "reason": "User requested cancellation"
  }
}
```

Priya renames her field to `requestId` and sends `reason` only when she has one.